`managed_agents` is the only value that a Keycloak realm should allow for the claim `platform` when it accepts grants from a self-hosted Claude Managed Agents deployment. Since `typ` isn't checked, the realm relies on this claim, which nothing but a workload authorization grant carries. A client policy names the deployment's provider in an `identity-provider-alias` condition and applies a client profile. Inside that profile, the limit is enforced by the `jwt-claim-enforcer` executor.